Every time Yusuf opens or resumes a Claude Code cloud session on his repository, his first message asks Claude to install the dependencies. A SessionStart hook, a command that runs after Claude Code launches, can do it for sessions outside a project's threads. He adds this to the repository's `.claude/settings.json`:

```json
{
  "hooks": {
    "SessionStart": [
      {
        "matcher": "startup|resume",
        "hooks": [
          {
            "type": "command",
            "command": "bash \"$CLAUDE_PROJECT_DIR\"/scripts/install_pkgs.sh"
          }
        ]
      }
    ]
  }
}
```

The `matcher` restricts the hook to the `startup` and `resume` events. `$CLAUDE_PROJECT_DIR` resolves to the repository root, so `scripts/install_pkgs.sh` is found whatever the working directory is. Yusuf writes his install commands in that script. SessionStart hooks also run locally, so keeping the install cloud-only takes a check in the script that `CLAUDE_CODE_REMOTE` is `true`.